**Q: I've always kept effort fixed for a whole conversation, since changing it throws away the prompt cache. Still unavoidable on Claude Sonnet 5.5?**

No. On supported platforms, Claude Sonnet 5.5 accepts a per-message `output_config`, which changes effort (how many tokens Claude spends) partway through a conversation and preserves the prompt cache. The new level is set with a `system` message in `messages`. Your concern does apply to the other route: a new top-level `output_config.effort` on the next request can invalidate all or part of the cache. One condition to check is the thinking mode. Varying effort per turn needs adaptive thinking, the default. With `thinking: {"type": "between_tools"}`, a per-message effort at a different level returns a 400 error.